Daniel is the Claude Code admin for a 200-person engineering organization. His support desk can help with only a handful of channel plugins, so he keeps a wiki page listing the approved ones and reminds people about it in meetings. He wants the list to live in configuration that he controls centrally.

The `allowedChannelPlugins` managed setting covers this. Claude Code 2.1.84 (March 26, 2026) added it so that team and enterprise admins can define a channel plugin allowlist, meaning a list of the channel plugins that are permitted. Daniel moves the approved entries from his wiki page into `allowedChannelPlugins` in the organization's managed settings. It is a managed setting intended for team and enterprise admins, and it concerns channel plugins specifically. He should make sure developers run 2.1.84 or later, which `claude --version` confirms.